**The `start` Skill in the Zoom Plugin**

The GitHub repository anthropics/knowledge-work-plugins holds a partner-built Claude plugin for planning, building and debugging Zoom integrations, in the directory `partner-built/zoom-plugin`. Its slash workflows are implemented as skills, which are instruction files for Claude kept under `skills/`. One of them, named `start` and invoked as `/start`, is the plugin's default entry skill for any Zoom integration or app idea. Its frontmatter reads:

```yaml
---
name: start
description: Start here for any Zoom integration or app idea. Use when you need to choose the right Zoom surface, shape the architecture, or route into the correct implementation skill without reading the whole Zoom doc set first.
---
```

The description names three uses: picking the right Zoom surface, shaping the architecture, and reaching the correct implementation skill. All three are meant to be possible without first working through the entire Zoom doc set.

The method has a fixed order. The skill instructs Claude to classify the request by its job-to-be-done, meaning what the user wants to accomplish, and not by product name alone. Claude is then to route the request into the right implementation skill, which is another skill in the same plugin. Product-specific Zoom references are brought in only after that route is clear.

A further aim of `start` is to prevent common early mistakes in Zoom integrations. It singles out two: confusion between the Meeting SDK and the Video SDK, and confusion between the REST API and MCP.